**Q: What's the right sequence when a tool call comes in marked `ask`? Python SDK, Claude Managed Agents, session has async tools.**

Decide, send, and for a custom tool, wait for the echo. Any tool-use event with `evaluated_permission` set to `ask` needs an allow or a deny from your client, and the moment to give it is when the event arrives, even if the session is `running`:

```python
client.beta.sessions.events.send(session.id, events=[
    {"type": "user.tool_confirmation", "tool_use_id": call.id, "result": "allow"},
])
```

Use `"deny"` as the `result` to refuse. If the allowed call is for a custom tool, one your code executes, sending the confirmation is not yet the signal to begin. Start it when the server echoes that confirmation back. With async tools, a pending approval holds only its own call, so the agent can continue other work meanwhile.